Watching a data-cleanup job from a browser at the library, an economist sees the page switch to a **Can't reach** notice. His first thought is that an hour of work on his home computer has stopped.

The notice doesn't say that. With Remote Control, Claude Code runs on your own computer and the browser or app is a window into it. At claude.ai/code or in the Desktop app, **Remote Control disconnected** or **Can't reach** means only that the browser or app lost contact with Claude Code on that computer. Neither message reveals whether Claude, or a subagent you were watching, is still working there. To find out, he has to check Claude Code on the home computer itself: whether it is running, and whether an interactive session shows a `Remote Control disconnected` line. What he finds determines how to reconnect.